Membership in the Claude organization is the only thing Claude verifies when it signs a member's sign-in to a third-party connector; SSO, MFA and the connector's own sign-in rules go unchecked. Two pieces of information about each member reach the connector from Anthropic, on the admin's instruction: an email address and a unique identifier. This is how Claude-issued auth operates, a beta option of Enterprise-managed auth on Team and Enterprise plans.